A real-estate startup runs a Claude agent that researches comparable homes and drafts listing text. To keep each job from sprawling, the developer wrote a loop counter that cuts the agent off, and she would prefer to hand the platform an allowance for the whole job.

Task budgets on Claude Platform match that goal. They are a beta feature, so every request that uses them carries this header:

```
anthropic-beta: task-budgets-2026-03-13
```

Four platforms offer the beta: the first-party Claude API, Claude Platform on AWS (the AWS offering that Anthropic operates), Google Cloud Vertex AI and Microsoft Foundry. Amazon Bedrock does not support task budgets. If the startup's agent calls Claude through Bedrock, it has to move to one of those four platforms or keep a different approach, such as the existing counter.